The S&P Global tear-sheet skill, in the partner-built plugin within Anthropic's anthropics/financial-services repository, prescribes two steps for a failed arithmetic validation. Claude first attempts to recalculate the metric from raw data. If the result is still inconsistent, Claude flags the metric as "N/A" rather than publishing incorrect numbers. The skill gives its reason in one sentence: "Quiet math errors in a tear sheet destroy credibility." A tear sheet here is a short company profile generated as a Word document from S&P Capital IQ data.